An online furniture marketplace wants fresh descriptions for its entire back catalogue. The developer must hand finance a quote by Friday and has pieced one together from blog posts, unsure whether bulk jobs cost less or whether any charge has been left out.

The complete price list for Claude is the Pricing page on Claude Platform, at https://platform.claude.com/docs/en/about-claude/pricing, and batch discounts are part of it. That makes it the place to build the quote from.

Requests sent through the Batch API are 50% off, on input and on output. The discount is taken from base prices per million tokens (MTok): for example, $2 input and $10 output on Claude Sonnet 5.6, or $10 and $50 on Claude Mythos 5.1, a model open only to verified organizations. The same page also carries prompt caching rates, where the cache read price depends on the model.